**What exactly goes into an "agent configuration"? I thought it was just a model name plus a prompt.**

It holds more than those two. In Claude Managed Agents, an agent configuration is the setup that a session runs, and it bundles five things:

- the model
- the system prompt
- tools
- MCP servers
- skills

Two properties make it more than a settings blob. It is reusable, so you define a code-review agent, for example, and run sessions from that same configuration instead of restating its parts. It is also versioned, so the configuration as a whole has versions.